Owen handles finance for a chain of bike shops. He types "make a sales screen" and worries that, with no design training, he lacks the vocabulary to ask for anything better.

Claude Design doesn't require a designer's background, but it rewards specific requests. A good prompt covers four things: the goal (what is being built), the layout (how things are arranged), the content (what information to display) and the audience (who will use it). One prompt that works well is "Create a dashboard showing monthly revenue with filters for region and product line."

Owen can extend that prompt by saying the dashboard is for store managers and that totals belong in the top row with a chart below. If something important is still missing, Claude asks clarifying questions when it needs more information.